**I maintain a Claude Code plugin marketplace. If I pin its `ref` to a specific commit, every teammate will get that exact version, correct?**

Only teammates on Claude Code 2.1.325 or later. That release changed the marketplace `ref` to accept the full ID of any commit on a branch or tag. Clients older than 2.1.325 cannot clone a pin of that kind, so a marketplace pinned to a commit this way stops loading for them. Before you switch to a commit pin, confirm that everyone who uses the marketplace has updated.